The `headers` parameter of a Claude API telemetry destination (beta), which sets headers for deliveries to an OpenTelemetry collector, rejects reserved names. Examples are `host`, `cookie` and `user-agent`, along with any name that starts with `content-`, `proxy-`, `x-forwarded-` or `anthropic-`. When the API runs this check, it counts an underscore in a name as a hyphen, so `user_agent` is treated like `user-agent`.